A regional coordinator planning a first trial of a new data tool has several country offices to choose from and asks how another organization picked its starting point. The International Rescue Committee (IRC) let a willing team go first in its Claude pilot.

Kristy Crabtree, the IRC's global lead of technology for programs, told Anthropic that the project began with a higher-level need for visualization of the IRC's data across sub-Saharan Africa. The IRC reached out to six different countries, and Burkina Faso was among them. In Crabtree's words, "They were actually the ones that raised their hands first." The pilot, which uses Claude to turn inconsistent frontline health data into offline dashboards, therefore took place in Burkina Faso, although the need behind it was regional.